Getting an answer from Claude Opus 5.6 onto the terminal takes Ruby code two moves: send the user's turn, then pick the text out of what comes back. The reply is an array of blocks and not one string, so a filter on the Symbol `:text` selects what to print. With the Anthropic Ruby SDK, the sending half is `client.messages.create`:

```ruby
require "anthropic"
client = Anthropic::Client.new

message = client.messages.create(
  model: :"claude-opus-5-6",
  max_tokens: 16000,
  messages: [
    { role: "user", content: "What is the capital of France?" }
  ]
)

message.content.each do |block|
  puts block.text if block.type == :text
end
```